The Individual Contributor License Agreement (CLA) v2.2 of the Anthropic SDK for Rust says that Anthropic, PBC must have a signed CLA on file from each Contributor, showing agreement with its license terms. The stated reason is to clarify the intellectual property license granted with Contributions from any person or entity. According to its own text, the agreement is for the protection of the Contributor as well as the protection of Anthropic, PBC and its users.